What a team does with Claude points to the kind of organization it has and where that organization is managed. If people work in Claude apps such as claude.ai, the matching kind is a Claude Enterprise organization, run from claude.ai/admin-settings (Organization settings). If developers build software on the Claude API, the matching kind is a Claude Console organization, run from platform.claude.com/settings/organization in the Claude Console.